**Q: Not using OpenCV. What's the RGB to YUV math for raw video in the Zoom Meeting SDK on Windows?**

The send-raw-data guide in the Zoom plugin (anthropics/knowledge-work-plugins repository), written for the Windows Meeting SDK, lists these formulas for manual conversion, where R, G and B are a pixel's red, green and blue values:

```cpp
// Y = 0.299*R + 0.587*G + 0.114*B
// U = -0.169*R - 0.331*G + 0.500*B + 128
// V = 0.500*R - 0.419*G - 0.081*B + 128
```

Both U and V carry a +128 offset, while Y has none. Green has the largest weight in Y, at 0.587. The guide offers this as the manual alternative to OpenCV's `cv::cvtColor` call with `cv::COLOR_BGR2YUV_I420`, and the target format in both cases is YUV420.